The YAML frontmatter in `SKILL.md`, the required file of a custom Claude skill, must contain two fields. `name` uses lowercase alphanumeric characters with hyphens and is limited to 64 characters. `description` briefly says what the skill does and is limited to 1024 characters. Both fields are required. An illustrative pair of values:

```yaml
name: financial-ratio-calculator
description: Calculates financial ratios.
```